**Q: I keep seeing a spreadsheet tool called Shortcut mentioned alongside Claude. Who makes it, and what is it exactly?**

Shortcut is an AI-powered spreadsheet tool made by Fundamental Research Labs, and it is the lab's first commercial product. It works across Excel, Google Sheets, and a standalone web and desktop app. Fundamental Research Labs is a research lab focused on building more human-like AI, and Anthropic's customer case study of the company described it as two years old when the study was written. The connection to Claude is direct: that case study covers how Shortcut uses Claude Opus 4.6 to handle complex spreadsheet work for enterprises.